**Who adds `https://`?**

Completing a bare hostname is your job, in two places. The SDK passes the URL as Claude wrote it to both the URL policy and the driver's `navigate` in the beta browser toolset, adding no scheme. Using one rule in both spots ensures the page that loads is the URL the policy approved. Anthropic's TypeScript example prepends `https://` whenever a case-insensitive scheme prefix is absent:

```typescript
const SCHEME_PREFIX = /^[a-z][a-z0-9+.-]*:/i;
const withScheme = SCHEME_PREFIX.test(url) ? url : `https://${url}`;
```

The Python SDK works the same way.